**Should I just leave `--force` in our apply script permanently?** *`ant apply` keeps refusing a deployment none of us touched.*

Don't. Check your `ant` CLI version first. Some older versions of `ant apply`, which syncs Claude API resources with files, read the `async_tools` field in the deployment response as an edit and refuse a deployment nobody changed. Updating to CLI version 2.18.0 or later avoids that false alarm.

Refusals can still occur after the update. From 2.18.0 on, the command refuses a deployment that was paused or unpaused since its last apply, even when the server paused it after a failed run. Whenever that happens, verify that nobody made other changes to your resources, then pass `--force` for that one apply only. The flag overwrites outside edits, so a permanent one would erase them unchecked.